**`action` in `mcp_tool_policy_updated`**

On the `mcp_tool_policy_updated` activity of the Claude API's compliance feed (`GET /v1/compliance/activities`), `action` is an optional field that may be null and has two possible values, `"reenabled"` and `"unspecified"`. It reads `"reenabled"` when the change lifted the organization-wide block on the MCP server, which is the block that a HIPAA configuration places. For any other change to a tool's permission restriction, `action` is left unset.

```json
{
  "type": "mcp_tool_policy_updated",
  "action": "reenabled"
}
```